**Accedia only works with clients inside Europe, doesn't it?**

Its own description says otherwise. Accedia is a European AI and custom software development company, but it states that it has established itself as a trusted technology partner for clients across 20 countries on 5 continents. The company was founded in 2012. On the Claude Marketplace service partners page on claude.com it is listed as "Accedia (Partner)" and carries the Select tier label.